Getting prompts, tool inputs and model responses onto the content attributes of Claude Code's beta OpenTelemetry spans takes two conditions at once. Detailed beta tracing, a debugging-only mode, has to be on via `ENABLE_BETA_TRACING_DETAILED=1` with `BETA_TRACING_ENDPOINT` (interactive CLI sessions also need an allowlisted organization). The attribute's own gating variable, such as `OTEL_LOG_USER_PROMPTS`, has to be set as well. Text beyond the content limit, 60 KB unless changed, is cut off, and the stable span schema doesn't include these fields. The attributes covered are `response.model_output`, `tool_input`, `user_system_prompt`, `system_prompt_preview`, `system_reminders` and `new_context`.